Encryption of an EFS workspace's data can rest on a key that you or your customer supplies, though neither of you is required to have one. EFS is Enterprise Frontier Safeguards, and offering it to Claude customers is in beta. A customer who holds their own key and bucket has a linked workspace, and any key they have is the one applied there. In the arrangement where you are the holder, any key you have is applied instead. This optional key is called a customer-managed key.